**Zoom Meeting SDK for Unreal: changelog and reference links look inconsistent. What do I trust?**

The Zoom plugin's "Unreal Common Issues" guide, in Anthropic's knowledge-work-plugins repository, files this under packaging contradictions and gives one rule: "If changelog/reference links look inconsistent, trust runtime behavior + validated wrapper docs + controlled test matrix." Those are three kinds of evidence used together. Runtime behavior is what the SDK actually does when it runs in Unreal. Validated wrapper docs are the wrapper documentation that has been checked. A controlled test matrix is a structured set of tests run under controlled conditions. The rule applies to the case where the changelog or reference links look inconsistent.